**Refused characters in a skill's frontmatter `name` (Claude Code)**

The `name` field sits in the frontmatter at the top of a Claude Code skill's `SKILL.md` file. When characters that Claude Code refuses, such as a zero-width space, `<`, `>` or two spaces in a row, occur only in that field, the skill itself still loads. The value is what gets dropped: the `/` menu doesn't show it, and typing it doesn't invoke the skill. Editing the `name:` line to remove the characters is the fix.